# Decision guide: filtering and ordering spend limits by organization type

The Claude API's List Spend Limits endpoint (`GET /v1/organizations/spend_limits`, in beta behind the `anthropic-beta` value `spend-limit-reads-2026-09-26`) behaves differently for Claude Console and Claude Enterprise organizations. Settle which kind you have before choosing filters.

| Question | Claude Console | Claude Enterprise |
|---|---|---|
| Order of results | Newest first, with any read-only `usage_tier` limit included | Grouped by scope type |
| `workspace_id` filter | Supported | 400 error |

Console organizations have an extra step: listing their limits is in an early access preview, and the Anthropic account team handles access requests.

**You want everything.** Send no filter. Omitting `scope_type[]` returns limits of all scope types.

**You want certain kinds of limit.** Use `scope_type[]`, an optional array of up to 100 items. Its values are `organization`, `organization_service`, `rbac_group`, `seat_tier`, `usage_tier`, `user` and `workspace`. Ask only for types that apply to your organization, because one that doesn't apply produces a 400 error.

**You want one workspace's limits.** Use `workspace_id` with an ID of the form `wrkspc_...`. The response keeps only limits whose `scope.workspace_id` matches. This filter is for Claude Console organizations only, and any other organization receives a 400 error.

**You want the most recent limits at the top.** A Console organization gets that order by default. An Enterprise organization does not: its groups arrive as `organization`, `seat_tier`, `rbac_group`, `organization_service`, `user`, and inside each group the order is fixed but is not creation order. To rank Enterprise limits by age, sort them yourself on each object's `created_at` datetime.